Two stopping points are available to a developer timing a Claude application. The clock can halt at the moment the first text or tool call shows up, or it can keep going until the task is entirely done, with all model calls and tool runs included. For an agent that loops through several tools, those are different moments. The first measurement is called time to first output (TTFT), and the second is time to last token (TTLT). The `/claude-api latency-optimize` workflow treats these as its two candidate metrics.